**Does the eval hill-climbing loop ask me before every edit?**

*I assumed `/claude-api hillclimb` would stop and show me each change to my Claude app before running the eval again. Isn't that how it works?*

That is the alternative mode, and it is not the default. By default, each round's change is applied for you and you review the result afterward. If you prefer a gate, you can have each round's diff shown for a yes/no before it runs. You pick between the two when approving the plan, and the choice is stored as `approve_each_round` in `_state.json`, the loop's state file. The default behavior looks like this in that file:

```json
{ "approve_each_round": false }
```